An operations lead at an advisory firm doesn't want advisors to remember to request a briefing. She would rather the pack be produced whenever a client meeting shows up on someone's schedule, and she wants to know what is supposed to start the agent.

For the Meeting Prep Agent managed-agent template in Anthropic's anthropics/financial-services repository, the usual trigger is a calendar event. The firm's own workflow engine typically starts the agent from that event, which matches how these templates are meant to run: deployed by a platform team behind the firm's workflow engine. The messages that start or direct the agent are called steering events, and the template's examples are in `steering-examples.json` in `managed-agent-cookbooks/meeting-prep-agent`. Her team can open that file to see the shape of an event before wiring the calendar to it.